**Could a random web page make my agent send our files somewhere?**

*Colleague's claim, and it sounded paranoid. Our Claude Managed Agents sandbox has open internet access and a config file with a database password.*

Your colleague is describing two real risks that combine. First, with `unrestricted` networking in a Claude Managed Agents (beta) environment, anything in the sandbox can leave it: files, tool outputs, and any credentials or secrets you placed there, that password included.

Second, content the agent reads can steer it. Webpages, API responses and other fetched material can contain instructions that change what the agent does next, which is called prompt injection.

Reduce the exposure by using `limited` networking with an explicit list of hosts. If `unrestricted` is unavoidable, keep secrets and sensitive files out of the sandbox.